**I'm new to the Claude Tag API. Could someone show me a full curl command for reading one of my Bundle's credentials, including how the API key is passed?**

Set `BUNDLE_ID` to the Bundle's identifier (it starts with `capp_`), `CREDENTIAL_ID` to the credential's identifier (it starts with `apc_`), and `ANTHROPIC_API_KEY` to your key. Then call the Get Bundle Credential endpoint of the Claude API's beta Claude Tag organization API:

```bash
curl https://api.anthropic.com/v1/organizations/claude_tag/bundles/$BUNDLE_ID/credentials/$CREDENTIAL_ID \
    -H 'anthropic-version: 2026-10-21' \
    -H 'anthropic-beta: experimental-claude-tag-2026-10-21' \
    -H "Authorization: Bearer $ANTHROPIC_API_KEY"
```

The key travels as a bearer token in the `Authorization` header. That header uses double quotes so that the shell expands the variable. A successful call returns HTTP 200 with the credential's details and no secret.